**Schedule trigger**

A schedule trigger runs a Claude Code cloud scheduled task (research preview, formerly a routine) on a recurring cadence, or once at a specific future time. In the creation or edit dialog on the web, you pick a preset frequency such as hourly, daily or weekly, and you enter the time in your local time zone. Runs set exactly on the hour, such as 9:00, can start several minutes late. A time a few minutes past the hour, for example 9:07, starts closer to what you scheduled.